**What a cached prompt adds to an eval bill**

Writing tokens to the cache costs 1.25 times the model's input rate, and reading them back is billed at a rate that varies from one Claude model to another. An eval whose app uses caching therefore has charges beyond base input and output tokens, which are priced at the listed rate. Leaving the cache out misstates the bill, so the estimate puts a price on every field of the pilot run's `usage`.